**The fix told me to drop the wait tool from `tools` after converting my async calls to ordinary ones. Is deleting that entry the only cleanup?**

There's one more piece. When you turn async calls into ordinary calls in the Claude Messages API and the fix also has you remove the wait tool, delete every `tool_addition` or `tool_removal` block that refers to it. These blocks make mid-conversation tool changes. This one, for example, has to go:

```json
{
  "type": "tool_addition",
  "tool": { "type": "tool_reference", "name": "wait" }
}
```

Earlier wait calls and their results can stay in `messages`. Remove the wait tool only if the fix says so, because doing so invalidates the prompt cache from the start.